Step 2 of the procedure-coding skill, part of Anthropic's anthropics/healthcare GitHub repository, is titled "Find each code with the lookup tools." It follows Step 1, in which Claude reads one encounter's documentation and abstracts a list of each distinct billable service. The opening instruction of Step 2 applies to that whole list: "For every item on your abstracted list, search before you commit." Claude is therefore directed to run a search on each service before settling on a code for it.